**How long does Anthropic wait for my Inference hooks server to rule on a prompt?**

Inference hooks, a Claude Enterprise feature, wait as long as **Prompt verdict timeout (ms)** allows. The field accepts 1 to 10,000ms and defaults to 5,000ms. On the Inference hooks settings page, look under the **Check prompts and tool calls** switch; if your page has no such switch, the field is under **Failure handling**.

The budget covers the entire exchange with your AI security server, the endpoint that returns allow or deny verdicts. A verdict that arrives late is treated as if the server were unreachable, so your failure handling choice applies. Pick the lowest value that your server can reliably meet.